**Do I need the customer's own workspace credential to create user profiles?**

*A teammate insists that when we offer Enterprise Frontier Safeguards (EFS) to a customer, the onboarding calls must be made from the exact workspace that customer's traffic will use. True?*

Your teammate is adding a restriction that doesn't exist. Onboarding calls on Claude Platform are the user profile calls and the eligibility list calls that onboard a customer to EFS, and they accept a credential for any workspace in the organization that carries your customers' traffic. The organization is what has to match. Messages API requests are a different case: each one goes through the workspace its credential acts on, and a request through the wrong workspace can succeed without EFS.